Part II, "Try one," of the 4D Framework exercise in Claude Academy's AI Fluency for Builders course has learners pick one real, waiting task from their builder brief, a document created in the previous lesson. Before opening AI, they write down which competencies apply (Delegation, Description, Discernment, Diligence) and what "good enough" looks like for the output. They then take one round with AI, aiming for a useful starting point and not a finished product.